An event-ticketing company has a house template for encryption keys that always adds a check on the calling account and an allowlist of network addresses. A developer is about to apply it to the key meant for a Claude workspace.

Neither addition belongs in a key policy for customer-managed encryption keys (CMEK) on Claude Platform on AWS. He shouldn't add the `aws:SourceAccount` condition, because Anthropic's calls to the key send only the source ARN. He shouldn't use IP-based restrictions in this policy either.

The account limit he wants already comes from `aws:SourceArn`, which stays on both statements for the service principal `aws-external-anthropic.amazonaws.com`. With the value `arn:aws:aws-external-anthropic:*:<AWS_ACCOUNT_ID>:workspace/*`, it confines that principal's access to workspaces in the AWS account that hosts his organization.